Weeks after launch, a bike-share developer noticed a typo: one sample input for the dock lookup tool had a station code in lowercase, though the schema's `pattern` demanded capitals. Requests to Claude Opus 5.6 had been succeeding the whole time. An earlier mistake, a missing required field, had been rejected at once.

Both outcomes match how the Claude API treats `input_examples`, the optional array of sample inputs on a tool definition. An invalid example usually produces a 400 error. In some cases, though, such as a schema that uses `pattern`, the API skips the check, and Claude sees the invalid example.

A successful request is therefore no proof that the examples are correct. The developer should validate every entry of `input_examples` against the tool's `input_schema` in their own code, for instance in a test that runs before each deployment.